Part of a failed federated authentication entry in the Claude Compliance API feed can originate with the caller. The explanation written for people to read may repeat header values of the presented token unchanged, `kid` and `alg` for example, and may contain error text too. Anything that displays or processes it should handle it as free text that the caller supplied. On a `platform_federated_authentication` activity this explanation is the optional `detail` field of `status`, given when the token exchange did not succeed.